**Q: My understanding is that if our vendor already ships an MCP server, the Claude for Manufacturing custom-connector skill won't build anything. Correct?**

Correct. On the skill's seven-tier access ladder, Tier 1 is a vendor MCP and Tier 2 is a community MCP. When the path is either of those, the skill says that nothing gets built and that setup instructions for the customer's admin are the whole output. It treats a vendor or community MCP that already exists as "a setup task, not an engineering one." Anthropic's skill file describes these admin instructions as the most common and most valuable output that custom-connector produces.